Bundles in Claude Tag, which an admin attaches to a scope such as a Slack workspace or channel, apply only where the New version answers. A channel where the Legacy version from the earlier Claude in Slack app is still in effect gets nothing from them. The version is set with **Claude Tag version** on the **Advanced** tab of the channel's page under **Claude's access > Channels**.